**The `n:<text>` filter in the Claude Code agents view**

`n:<text>` is a filter for the agents view that matches session names and tasks against the text after `n:`. Claude Code 2.1.287 added it on October 1, 2026. With that release, a filter also began showing matches inside collapsed sections, and pressing Enter opened the first match. Version 2.1.288, on October 2, 2026, changed Enter to open the session whose name matches best.

```
n:<text>
```